A support agent at a scheduling app for driving schools needs a rule: when a spending-related failure appears, who should be contacted, the school or the company's own admin?

The status and code decide it. The app uses linked billing, a Claude Platform OAuth beta in which each school's Claude organization pays for its Claude API requests.

- **429 `enforced_spend_limit_reached`:** your organization hit its usage tier's monthly spend cap. The school's spend cap for your app isn't the cause, so the school can't fix it. Request a higher monthly spend cap or wait for the next month (UTC).
- **402 `linked_organization_spend_limit_reached`:** the limit is on the school's side. Ask someone there with the Admin or Billing role to check, in the Claude Console, their spend cap for your app, their monthly spend limit and their credit balance. The response doesn't say which applies.